**Q: I heard that fallback for refused Claude requests only exists as an SDK thing. True? I'd rather configure it in the request itself.**

Not true. Claude Platform has two ways of falling back, meaning letting another model take over a refused request.

- **Server-side fallback** uses the `fallbacks` field in the request. Its rules cover how each attempt's settings resolve, how it works with other features and what the response holds afterward.
- **Client-side fallback** uses middleware in the SDKs. It has its own retry rules, and its names and options are defined for each SDK.

The SDK feature that you heard about is the client-side kind. Since you want the configuration to live in the request, server-side fallback with `fallbacks` is the one that fits.